**Two fixes when a HIPAA-enabled organization has a feature refused**

HIPAA readiness is enforced for a whole Claude API organization, and a request containing an ineligible feature can be rejected. If the request can work without the feature, drop it and send the request again. If the feature is necessary and the workload doesn't require HIPAA readiness, run that workload in a separate organization. The rejection is a `400` `invalid_request_error` that lists what was refused, for example "The requested features are not available for HIPAA-configured organizations: code_execution." Coverage still has to be checked in the signed Business Associate Agreement, since an accepted request isn't proof of it.